The "Server-to-Server OAuth With Webhooks" guide in the partner-built Zoom plugin, found in Anthropic's knowledge-work-plugins repository, includes this among its hard requirements: "Respond `200` quickly; do heavy processing asynchronously." A Zoom webhook handler is therefore expected to send its `200` response promptly and leave heavy processing to asynchronous work. The guide's architecture matches this, ending with a handler that verifies authenticity and enqueues async work.